A user holding a set of designed protein binders might ask which of them should go to the lab, or might request controls, a specificity panel or a validation dossier. The same user could simply say "check developability", "sequence liabilities", "validate these binder designs" or "run the gauntlet on these". Each of those requests matches a use case written into the description of binder-gauntlet, Anthropic's skill for checking designed binders, found in the anthropics/life-sciences GitHub repository.